Marcus, an IT administrator, is writing onboarding notes for new Claude Code users. His draft has a step telling everyone to add Anthropic's plugin catalog manually, and he wants to know whether that step is needed.

Usually it isn't. Claude Code adds the official marketplace, `claude-plugins-official`, on its own the first time a user starts an interactive terminal session. A marketplace is a catalog of installable plugins, so new users can browse and install from it without setup.

Two things can block that automatic step: a managed policy, or the `CLAUDE_CODE_DISABLE_OFFICIAL_MARKETPLACE_AUTOINSTALL` variable. If a colleague reports that the official marketplace is missing, those are the two controls Marcus should check. They are also the ways he could stop the automatic addition if he chose to.